A new Model Context Protocol (MCP) proposal has no number while it is first being written, since an SEP takes its number from its pull request and that pull request has not been opened yet. The author therefore names the draft `seps/0000-{slug}.md`, with `0000` standing in for the real number, and then submits it, plus any supporting materials, in a pull request. This opening sequence is set out in SEP-1850, the PR-Based SEP Workflow accepted on 2025-11-28.